Consider an application on Claude Platform that answers questions about a long report, where every statement should trace back to the report itself. The developer can let Claude express uncertainty, have responses built on passages quoted word for word, and use citations to verify the claims that are made. Taken together, these techniques minimize made-up or unsupported statements in the output, and they make up the guardrail practice called reducing hallucinations.